**When the group order changes in the middle of a listing**

Suppose a client in a Claude Enterprise organization has fetched the first page of RBAC Groups with Claude Code managed settings, and the precedence order changes before it asks for the second. The follow-up request does not return the next page. The correct recovery is to restart the listing at page one. The signal for this situation is HTTP status `409`, returned by `GET /v1/organizations/claude_code/managed_settings/rbac_groups` in the beta Claude Code Managed Settings API.